Sometimes one step of an agent loop has two things to pass along: a message from the user and a reminder from the application. With Claude Sonnet 5.5 or Claude Haiku 5.5 on the Messages API, these travel separately and are never combined in one block. The user's words become a `text` block after the last `tool_result` in the `user` message. The application's reminder comes next, after that `user` message, as a mid-conversation system message, which is an entry in `messages` with `"role": "system"`.